Anyone looking for a talk on putting Claude Cowork to work against financial crime, and on using it to optimize workflows where the stakes are high, can find one in the Code w/ Claude 2026 program. A recording is available to watch from the session's claude.com page. The title to look for is "Fighting financial crime with Claude Cowork".